Claude Code 0.2.117 changed the JSON output of `--print`, the non-interactive mode, so that it returns nested message objects. Anthropic labeled this a breaking change and gave its reason as forward compatibility while new metadata fields are introduced. The release also introduced `settings.cleanupPeriodDays`, the `CLAUDE_CODE_API_KEY_HELPER_TTL_MS` environment variable and `--debug` mode.